**What a delete button in a session sidebar should call**

When a user removes a conversation from a sidebar built on the Python Claude Agent SDK (v0.1.51+), hiding it is usually safer than erasing it. Hiding means tagging the session, for example as `"__hidden"`, and skipping that tag when rendering the list, which keeps the data recoverable.

```python
tag_session(session_id, "__hidden", directory=project_dir)
visible = [s for s in list_sessions(directory=project_dir) if s.tag != "__hidden"]
```

Actually removing the transcript file from disk is the job of `delete_session(session_id, directory=project_dir)`, which performs a hard delete. `project_dir` stands for the project directory that the sessions belong to.